**My understanding is that each row in the alerts table of an oncall-handoff report needs its Slack thread linked, the same as incidents do. Is that right?**

Yes. The report template for the `oncall-handoff` skill, part of the claude-tag-oncall plugin, says every incident block, every open item and every alerts-table row links the Slack thread where it was handled. When an incident channel exists (a short-lived channel opened per incident, or a shared alerts feed), that gets linked too. In the alerts table, the thread link can go in the verdict column or in a dedicated link. The wider rule is links on everything a reader might want to open, and it names incidents, threads, monitors, changes and tickets.